**Resource or Tool? Choosing How an MCP Server Offers Information**

A server built on the Model Context Protocol (MCP) can make information available to Claude as a resource or through a tool. A resource is data the server exposes for direct inclusion in a prompt, with no tool call needed to access it. A tool is something the AI model calls. Four questions help settle which one fits.

*How often does the content change, and how often is it referenced?* Static or semi-static content that people reference frequently suits a resource. A dynamic operation suits a tool.

*Who decides whether the information is needed?* When the AI should judge from the conversation context whether to access certain information, use a tool. When a user has already named the document they want discussed, for example by mentioning it in their message, a resource fits, because the application can place the content in the prompt.

*Does the number of API calls matter?* Resources are particularly useful when you want to reduce it.

*Must the content be available right away?* Choose a resource when the content should be immediately available in the prompt context.

The case for resources rests on efficiency. When resource content is part of the prompt, Claude receives the document at once and makes no additional tool calls to reach it. Tools remain the better choice for dynamic work and for cases where the model should make the access decision itself.